**Why is Claude Sonnet 5.5's range so wide in Anthropic's defect-search results? 0.669 to 0.788 looks like an outlier should have been dropped.**

Nothing was dropped, and the results differed by month. On that internal benchmark, which runs on Claude Managed Agents and scores F1 (a balance of precision and recall) on 130 planted defects, Claude Sonnet 5.5 alone ran three times in October 2026 and seven times in November 2026. The October runs scored 0.783 to 0.788. All seven November runs scored below them, at 0.669 to 0.775. The cause is not known, and every run counts toward the mean of 0.760. One cost figure also moved: a Claude Fable 5.1 orchestrator with Claude Haiku 5.5 subagents cost $85.77 USD per run in October and $89.06 USD in November.